# How to install Claude Duet for Mac and sign in

Claude Duet for Mac is a desktop app that puts Claude Duet in a window of its own. It uses the same account as the phone and the web, so the same chats and tasks appear there. It is available on Pro, Max, Ultra, and Team plans, and on Enterprise plans in the private beta.

**Check three things first**

- The Mac has Apple silicon and runs macOS 26.5 or later. On other Macs, use claude.ai/duet.
- Your plan is supported. On Team and Enterprise plans, Claude Duet must also be on for your organization.
- You are in a country where Claude Duet is available.

**Install**

1. Open the file you downloaded.
2. Drag Claude Duet to Applications.
3. Open Claude Duet from Applications.

A prompt to move the app to Applications means that it is still running from the download, where it can't update itself. Click "Quit and show in Finder," drag the app to Applications, and open it again. If the Mac asks for an administrator's password during the drag, put the app in your home folder instead.

**Sign in**

You can use Google, your email address, or your organization's single sign-on. You must be 18 or older, and macOS may ask to share your age range before you continue.

Email sign-in works with a code:

1. Open the email that you are sent and click "Sign in."
2. Read the six-digit code on the page that opens.
3. Type that code into Claude Duet.